**Q: Is prompt caching part of the "Getting more out of Claude Platform" session at Code with Claude? I assumed it would be shown working live.**

That assumption is right. Prompt caching is one of the topics that the Code with Claude session "Getting more out of Claude Platform" covers through live demos. Anthropic's description tells attendees that "you'll see what great prompt caching looks like." It is the first capability listed for the session, whose three stated goals are cutting cost, managing context and boosting intelligence. The other topics are keeping context lean for long-running agents and the advisor strategy.